A brewery's recipe-development tool, written in Java, shows Claude's suggested grain bill line by line and files the finished answer next to older recipes. The developer currently sends every request twice: once streaming, for the screen, and once non-streaming, to get a complete reply object for the archive.

One streaming request is enough with the Anthropic Java SDK. Its `MessageAccumulator` helper, imported as `com.anthropic.helpers.MessageAccumulator`, records the events of a streamed response as the application processes them. From those events it builds a `Message` similar to what the non-streaming API would have returned, so the display and the archive share a single call.

```java
MessageAccumulator accumulator = MessageAccumulator.create();

try (StreamResponse<RawMessageStreamEvent> streamResponse =
         client.messages().createStreaming(params)) {
    streamResponse.stream()
        .peek(accumulator::accumulate)
        .forEach(event -> IO.println(event));
}

Message recipe = accumulator.message();
```

Here `client` is an `AnthropicClient` and `params` is a `MessageCreateParams`.